**Can I restrict which models go to one gateway upstream? I assume failover would ignore any such rule.**

Failover respects it. Claude Code 2.1.295, dated October 8, 2026, added an optional `models` list to every upstream of the Claude apps gateway, an upstream being a provider such as Amazon Bedrock that the gateway forwards requests to. When an upstream has the list, only the models named in it are sent there, and that holds during failover as well. You don't have to spell out each model name in full: one `*` in an entry works as a wildcard. The list is optional, so add it just to the upstreams you want to limit.